**How requests and agent turns relate in a session trace**

*I'm used to parent spans fully enclosing their children. How does Claude Managed Agents lay out the send call and the agent's work that follows?*

OpenTelemetry tracing gives every Sessions API request its own span, and every agent turn its own `anthropic.session.turn` span. When a request starts a turn, the turn hangs under that request. Sending a user message with `sessions.events.send` looks like this:

```text
anthropic.sessions.events.send   (SERVER span, from the API)
  anthropic.session.turn
```

Enclosure in time doesn't hold here. The turn span is a child of the request's server span, yet it can keep running after that server span has ended. Read the agent's working time from the turn span, not from the send request's duration.